Long waits for a result that does arrive in the end suggest that Claude Fable 5 can be set lower, and so does wanting a quicker, more interactive working style. Quality at the reduced settings remains good, frequently above what prior models delivered at `xhigh`. The control to reach for, and the main trade-off among intelligence, latency and cost on Claude Fable 5, is effort:

```json
{"output_config": {"effort": "medium"}}
```